In Claude Tag, the organization's allowed model list governs Slack channels. That list applies regardless of the model access on your own account. When you mention Claude in a channel and ask for a model, the question Claude checks is whether your organization allows it, not whether your personal account can reach it. Claude Tag is available on Team and Enterprise plans and isn't offered on individual plans (Free, Pro, Max, or Ultra) or for third-party deployments.